**What the ncr-writeup skill does when an input is missing: a comparison**

The `ncr-writeup` skill in the Claude for Manufacturing plugin writes nonconformance reports (NCRs). It needs no connector: a pasted finding and an uploaded drawing are enough for it to run. Each missing input changes its output in a defined way.

| Missing input | What the skill still does | What it records, flags or refuses |
|---|---|---|
| Inspection export | Works from the finding as described | Measurements are whatever the inspector reports |
| Consolidated dataset, or its `inventory` tab | Asks where the parts are, location by location, or reads the ERP or an inventory export | Each answer is unverified until confirmed; a missing tab is never read as zero on hand |
| Quality document library | Writes the NCR without searchable history | Records `no_searchable_history`; never presents the case as a first occurrence |
| Plant's or customer's template | Uses a neutral NCR structure covering its four questions (what was found, against which requirement, how many parts, where they are) | Flags that the controlled template was not available |
| Customer contractual terms | Drafts the escape notification, the notice to a customer that holds suspect parts, with no computed deadline | Asks where the terms are recorded; does not guess a window |
| `Artifact` or `ArtifactData` tools | Produces the NCR unaffected and offers the Quality page in the conversation, showing this NCR only | Says "The Quality Register was not updated." |

The last row has a further consequence. The Quality Register is the site's dashboard of NCRs run through the plugin, and without those tools a request to close an NCR is not recorded. The reply states that plainly.